`strict: true`, the setting for strict tool use on the Claude API, normally makes tool inputs follow a tool's JSON Schema, but two toolset entries refuse it. One is the computer use entry, `computer_toolset_20260801`. The other is the browser use entry, `browser_toolset_20260801`. Setting `strict: true` on just one of the two is enough for the request to be rejected, so both entries must be sent without it.